Before letting the shop floor depend on a new tool, an IT lead asks a routine question: if something breaks, who fixes it, and can his team send in a patch?

For the Claude for Manufacturing plugin in Anthropic's claude-plugins-official GitHub repository, the README answers directly with a maintenance status. The plugin is a reference implementation. It is not actively maintained or monitored, and it is not accepting contributions. Issues and pull requests may not receive a response. The project is provided AS IS, without warranty.

In practice, he cannot count on a bug report being answered or on a fix from his developers being merged. When he weighs using the plugin's skills for quoting, breakdown diagnosis or morning reporting, he has to plan around software that comes with no warranty and no active monitoring.